A publisher's finance analyst, Tom, is forecasting costs for two jobs: tagging short reader emails and summarizing whole manuscripts. He assumes that one rate covers both, and his estimate for the long documents comes out too low.

Claude Haiku 5.5 on the Claude Platform has two price tiers, set by prompt length. All prices are per million tokens (MTok).

| | Prompts ≤ 100K tokens | Prompts > 100K tokens |
|---|---|---|
| Input | $0.10 / MTok | $0.50 / MTok |
| Output | $0.50 / MTok | $2.50 / MTok |
| Cache read | $0.01 / MTok | $0.05 / MTok |
| Cache write | $0.125 / MTok | $0.625 / MTok |

The prompt caching prices reflect a 5-minute TTL (time to live). Each rate in the longer tier is five times the shorter one, so Tom budgets the emails at the lower tier and any manuscript prompt over 100K tokens at the higher tier.